**Switching on context editing from a Node.js service**

An engineer on a tabletop game companion app has a ticket asking him to opt in to a pre-release Claude API capability on the team's Node.js server. The ticket names the feature, context editing, and he needs the exact request that enables it.

Context editing is a beta feature, meaning that it is offered ahead of general release. In the Anthropic TypeScript SDK (`@anthropic-ai/sdk`), he sends the message through the client's `beta` property and lists the feature's beta header value, `context-management-2025-06-27`, in the `betas` array. With the model `claude-opus-5-6`, the request looks like this:

```typescript
const client = new Anthropic();
const response = await client.beta.messages.create({
  model: "claude-opus-5-6",
  max_tokens: 1024,
  messages: [{ role: "user", content: "Hello, Claude" }],
  betas: ["context-management-2025-06-27"]
});
```

The `model`, `max_tokens` and `messages` fields are the same ones that a regular message request carries. The `beta` path and the `betas` field are the additions.